The dcf-model skill, part of the model-builder plugin in Anthropic's financial-services GitHub repository, guides Claude in building discounted cash flow (DCF) valuation models in Excel. Its border standards are mandatory and use three line weights: thick at 1.5pt, medium at 1pt and thin at 0.5pt. Individual cells inside tables get no borders at all, which keeps the tables clean and easy to scan. The skill states that models without professional borders "are not client-ready."